**Q: Can I skip creating an organization in Claude for Government and go straight to routing rules?**

Only if one already exists. A Claude for Government tenant needs at least one organization before anyone can be routed anywhere, since a routing rule places a person in an organization at sign-in.

Check the Organizations step of the tenant setup wizard. If Anthropic already created an organization for you, the step lists it and you can move on. If you need to add one, fill in the **Add organization** form on that step.